Leila, a backend developer, has three working syntax checkers named `validate_json`, `validate_python` and `validate_regex`, each returning 10 for output that parses and 0 for output that does not. Her evaluation loop needs a single call that sends every answer to the right checker.

Claude Academy's "Claude with Google Cloud's Vertex AI" course handles this step of code-based grading with a Python function called `grade_syntax`, which reads the `format` field of the test case:

```python
def grade_syntax(output, test_case):
    if test_case["format"] == "json":
        return validate_json(output)
    if test_case["format"] == "python":
        return validate_python(output)
    return validate_regex(output)
```

A format of `"json"` goes to the JSON validator and `"python"` goes to the Python validator. There is no explicit test for regex: any other value falls through to `validate_regex`. Leila therefore makes sure that each test case carries the `format` value that matches its task.